The `session.status_idled` webhook is what keeps an unattended run moving in Claude Managed Agents (beta header `managed-agents-2026-04-01`). A scheduled deployment starts sessions from a cron schedule, and no client is attached at that moment. If a tool call pauses for approval, the handler for this webhook has to answer it, or the run waits indefinitely. One exception applies: when the session has async tools, enabled on the deployment with `async_tools: {type: "enabled"}`, the webhook might not fire for such a call. Those deployments also need code that lists the events of sessions in the `running` state.